**`environment_id` and `working_directory` on a Bedrock session**

`environment_id` holds a Bedrock AgentCore runtime ARN in Anthropic's example Managed Agents session on Amazon Bedrock, and `working_directory` holds the path `/mnt/workspace`. Both are top-level fields of the session object that the Claude API's beta Archive Session endpoint returns with status 200:

```json
"environment_id": "arn:aws:bedrock-agentcore:us-east-1:111122223333:runtime/example-sandbox-a1b2c3d4e5",
"working_directory": "/mnt/workspace"
```

The example ARN names the service `bedrock-agentcore` and the region `us-east-1`.